**Postmortem: the upgrade test that could not fail**

*What happened.* A team moving a coding assistant to Claude Fable 5.2 on the Claude API wanted to know whether their harness, the code that assembles each request, would trip preserved thinking. That check compares each replayed `thinking` block's `signature` with the `system` prompt, `tools` and earlier messages as now sent, and either drops the block (`drop_block`) or fails the request (`error`) on a mismatch. The team replayed saved conversations with the probe script `drop_block_probe.py`, saw no breaks, and approved the upgrade. A second test later showed that the harness trimmed old tool results, which is an edit the check catches.

*Cause.* The saved conversations came from an older model without preserved thinking. Blocks minted by such a model hold no conversation record, so the API had nothing to verify and no prefix break could appear, whatever the harness did.

*Signals that were skipped.* The probe prints the model ids found in a capture, and nobody read them. Its other two safeguards also went unused: `--dry-run` reports how many thinking blocks will be replayed, and a warning appears when a conversation's maximum replayed-thinking count is zero.

*Corrective actions.*

1. Record every test slice on the model being adopted, here Claude Fable 5.2.
2. On each run, read the replayed-thinking number before reading the break count, and doubt the slice before crediting the harness.
3. Accept a zero only from a target-model slice that replays thinking on most turns. Label any other zero a broken measurement.

```text
python3 drop_block_probe.py captures/ --dry-run
```

This command validates the capture and prints the plan without sending anything.